**Joining a channel only when somebody is watching it**

Diego's support agents follow different Slack channels, and his bot must be in a channel to see its messages. Today he adds and removes the bot by hand whenever interests change.

His MCP server can automate this with subscription lifecycle hooks, from the non-normative server SDK guidance of SEP-3415, the MCP Events extension (Final, created 2026-10-05). They exist for upstreams that need configuring per subscription. The Python example pairs a setup hook with a teardown hook:

```python
@server.on_subscribe("slack.message")
async def on_subscribe(context, arguments, subscription_id):
    await slack.join_channel(arguments["channel"])

@server.on_unsubscribe("slack.message")
async def on_unsubscribe(context, arguments, subscription_id):
    await slack.leave_channel(arguments["channel"])
```

The first hook starts the upstream listener for that subscription's arguments, and the second removes it. The SDK invokes both in every delivery mode (poll, push and webhook), so Diego writes the join and leave logic a single time.